**Where are the prompts and responses in my Anthropic SDK OpenTelemetry spans?**

They are left out by default. The SDK's content mode, which decides whether spans carry prompts and responses, starts at `metadata_only`. Switch it to `content`, either in code or with `ANTHROPIC_OPEN_TELEMETRY_TRACES_CONTENT_MODE=content`. In Python the option is `traces.content_mode`:

```python
client = Anthropic(open_telemetry={"traces": {"content_mode": "content"}})
```

Other SDKs name it differently:

- TypeScript, Java, PHP: `traces.contentMode`
- C#: `Traces.ContentMode`
- Go: `option.WithOpenTelemetryTracesContentMode()`
- Rust: `Traces::content_mode()`

If you already pass `open_telemetry` to the client, set the mode there, because that option overrides the environment variable.